**How to plan test automation in Qase with the Quality Supervisor plugin**

Quality Supervisor is a Claude marketplace plugin that reaches Qase through its included Qase connector, which connects to `mcp.qase.io`. Three of its components bear on automation planning. The order below is one way to combine them, and each description follows the plugin's listing.

**1. Locate thin coverage.** Ask about coverage gaps, untested areas or what is missing tests. Questions of that kind are what `analyzing-test-coverage` is for, and it finds where the Qase project's test coverage is thin.

**2. Rank the manual cases.** Use `prioritizing-automation-candidates` on the project's manual test cases. It orders them by how much manual QA time would be saved by automating each one. For every case it also recommends a layer at which to automate: e2e (end-to-end), API or unit.

**3. Tie the autotests to their Qase cases.** When automated tests (autotests) exist in the repository, `linking-test-cases` matches them to Qase test cases by meaning. The process has a confirmation step:

- It first proposes a mapping between autotests and cases.
- That mapping is presented for confirmation.
- The confirmed case IDs are then written into the test code, using each Qase reporter's own syntax.

Step 3 edits the repository's test code, and the IDs that it writes are the confirmed ones. Steps 1 and 2 produce findings about the Qase project: where coverage is thin, and which manual cases are worth the most saved time.